A game studio uses an agent to playtest hundreds of dialogue branches, and a developer is building a debug viewer. He searches the events for the script that coordinates the helpers and for each helper's returned verdict, and finds neither. The job is a workflow run in Claude Managed Agents (beta), where the workflow is a program that the agent writes to run many agents and combine their results.

Three things are not visible to the client: the workflow's code, the tool calls that the agent makes to start and manage runs, and the result that each thread returns to the workflow. For the first there is a route: the developer can ask the agent for the workflow. The viewer can show progress from events such as `workflow_run.phase_started` and `workflow_run.phase_ended`.